Picture a CLI tool that listens on port 8123 during one run and on port 50500 during the next. One registration can cover both runs in signing in with Claude, a beta feature for which parameters may still change. Each authorization request names the port actually in use, so `redirect_uri` is `http://localhost:8123/callback` the first time and `http://localhost:50500/callback` the second. What allows this, for CLI and desktop apps alike, is an asterisk registered as the port: `http://localhost:*/callback`.